**Q: I pass a long custom prompt to Claude Code with `--system-prompt` on Amazon Bedrock. Can the top part be cached separately from the rest?**

Yes. Put a `__SYSTEM_PROMPT_DYNAMIC_BOUNDARY__` line in the prompt. Claude Code 2.1.334 (December 1, 2026) changed `--system-prompt` so that the text above that line gets its own cache breakpoint on Bedrock, Google Cloud's Agent Platform, Foundry and gateways, or when experimental betas are off. The prompt would be laid out like this:

```
Text that gets its own cache breakpoint
__SYSTEM_PROMPT_DYNAMIC_BOUNDARY__
The rest of the system prompt
```

The marker has two underscores at each end. The change depended on both conditions: the boundary line in the `--system-prompt` text, and one of those providers, a gateway, or experimental betas turned off.